Default effort is one of the settings that differ between the two recent Sonnet models on the Claude API. Claude Sonnet 5.5 defaults to `high`, and Claude Sonnet 5.6 defaults to `medium`. Effort is the control for thinking depth, latency and cost. Under adaptive thinking, where the model itself decides how much to think, effort steers that decision.